A tutoring app gives each student's agent a memory store, and its admin dashboard re-lists every store once a minute just to notice additions and removals. Claude Managed Agents (beta, header `managed-agents-2026-04-01`) can push those changes instead through webhooks, which are HTTPS notifications of major state changes. Three event types cover memory stores:

- `memory_store.created` fires when a store is created, either by you or by an Anthropic-operated process that clones one of your existing stores.
- `memory_store.archived` fires on archival. Archiving a store that is already archived emits nothing.
- `memory_store.deleted` fires on deletion, and that includes deleting a store that was archived earlier.

Subscribe the dashboard's endpoint to all three types. Write the creation handler so that it accepts stores the app did not create itself, because a clone made by Anthropic's process triggers the same event.